Twice in one job, a hiking-guide generator on `claude-sonnet-5-6` trimmed its conversation and inserted a recap. Its developer is unsure what to subtract from the job's token allowance: the latest trim, both trims, or everything including the recap.

With task budgets (beta on the Claude API, header `task-budgets-2026-03-13`), the value of `task_budget.remaining` is `total` minus a cumulative figure: the usage of all messages the client has removed so far. If the first trim removed 30,000 tokens and the second 25,000, both are subtracted:

```python
tokens_spent_so_far = 30000 + 25000

output_config = {
    "task_budget": {
        "type": "tokens",
        "total": 128000,
        "remaining": 128000 - tokens_spent_so_far,  # 73000
    },
}
```

The recap now in the history is left out of the sum, as are recent messages that are still being sent. The server counts those tokens itself when it runs Claude's countdown.